A sales trainer reviews his own customer calls to pick examples for a workshop. He would like to know what Claude can reach about those calls: only that they took place, or also what was said. The calls are stored in Salesloft, and the Salesloft integration on the Claude marketplace lists four conversation tools among its 14:

- `search_conversations`
- `conversation_by_id`
- `conversation_recording_by_id`
- `conversation_transcript_by_id`

One is a search tool, and the other three have names ending in `_by_id`, covering the conversation, its recording and its transcript. Conversations are one of the subjects that the listing says users can ask Claude about, and it names call transcripts among the material that answers are grounded in. The listing also says that users only see their own data, so the calls the trainer asks about are his own.